MCP Apps is the extension of the Model Context Protocol (MCP) for building interactive UI applications, and it combines two MCP primitives, tools and resources. The extension is under active development. Developers who run into a problem with it, or who have an idea for improving it, are invited to open an issue on the `modelcontextprotocol/ext-apps` GitHub repository, and wider conversation about where the extension is heading happens in that repository's GitHub Discussions.